**Q: I'm building an iPhone app with Code in Claude Desktop, and I'd love for Claude to check my form in landscape with the keyboard up. Can it do things like that in the iOS Simulator?**

It can. Claude Desktop v3.6556.1 (2026-10-22) added three abilities for Claude in the iOS Simulator, as part of Code:

- Pressing keys such as Return, Delete and the arrows.
- Rotating the simulator.
- Showing or hiding the on-screen keyboard.

For your form, you could ask Claude to rotate the simulator, show the on-screen keyboard, press Return and then hide the keyboard again. If you run a Claude Desktop version older than v3.6556.1, update to get these actions.